**The five steps of the example launch-design-process skill**

`launch-design-process` is an example Claude skill, or written set of steps, for producing launch graphics. Its five steps are:

1. Lay out the requested artboards (the individual pieces on one design canvas) to the brand guidelines.
2. Use the approved quotes, numbers and product lines word for word.
3. Cite where each one came from.
4. Apply the corrections from the first launch design.
5. List any wording that is Claude's own.